**Decision guide: matching a request to a TRES Finance Plugin skill**

The TRES Finance Plugin for Claude Code includes several skills, and each is described by the kind of request it is meant for. Four of them can be told apart by asking what the user wants done.

**Does the user want to collect data, pull balances or sync wallets?** That is the job of tres-data-collection-commit. It triggers on-chain data collection, which TRES Finance calls a "Commit". One condition applies: the skill is for wallets that have already been onboarded.

**Does the user want to validate, verify, cross-check or audit TRES balances?** The match is tres-asset-balance-validation, which checks wallet balances in TRES Finance against DeBank and produces a discrepancy report.

**Is the question about cost basis?** The tres-cost-basis skill manages cost basis calculation in TRES Finance. It can check status, trigger a recalculation, review financial issues, and view or change the strategy. The strategies named are FIFO, LIFO, AVG, MAX_GAINS, MAX_LOSSES and FIFO_IMPAIRMENT.

**Are swaps leaving residuals in a clearing account?** Requests to reprice swaps or fix clearing account residuals belong to tres-asc845-swap-reprice-skill. It reprices swap transaction legs under ASC 845, whose title is Nonmonetary Transactions, so that clearing accounts net to zero.

The first two skills both involve balances, and the verb separates them. Pulling balances means collecting on-chain data through a Commit, while verifying balances means comparing them with DeBank.